A small brewery chain runs its ordering-system integration on two plain servers with no Kubernetes. The developer has rebuilt the containers to trust the office's inspecting proxy and needs both machines to run those exact builds.

On a Docker Compose install of an MCP tunnel in Claude Enterprise, the image references live in `.env`. `PROXY_IMAGE` selects the `tunnel-gateway` image, and `TUNNEL_CLIENT_IMAGE` selects the `tunnel-client` image. Each value takes the form `<repository>@<digest>`:

```bash
PROXY_IMAGE=registry.example.corp/tunnel-gateway@<digest of your build>
TUNNEL_CLIENT_IMAGE=registry.example.corp/tunnel-client@<digest of your build>
```

The digests are those of the developer's own builds, and she changes only the variables for images that she rebuilt with the forward proxy's certificate authority (CA) certificate. She also signs in to her registry on each host. If the install's files aren't written yet, she records each repository and digest for later.